Model choice decides whether two tasks are possible with Claude on `bedrock-runtime`, the Amazon Bedrock endpoint for `InvokeModel` and `Converse`. Attaching a user profile needs a model that accepts a user profile ID; place that ID in the body of the request and keep it out of the headers. Getting a token count needs one of the select models with token counting support, plus an AWS SDK to make the call. The Bedrock API that performs the count is `CountTokens`.